`read`, `write`, `edit`, `glob` and `grep` are the five file tools in the built-in toolset of Claude Managed Agents (beta). `read` reads a file from the sandbox filesystem, and `write` writes a file to it. `edit` carries out string replacement in a file. `glob` does fast file pattern matching with glob patterns, while `grep` searches text with regex patterns. Including `agent_toolset_20260401` in the agent configuration enables them by default.